**Q: Legora plugin for Claude: how many tools, and what are they called?**

One. The Legora plugin's page on the Claude marketplace lists a single tool, named `ask_legora`. No other tool appears in the listing. The name fits what Legora's listing says the plugin does: Claude can ask Legora a question and get back a grounded text answer, with links to Legora for citations, source review and auditability. The Legora MCP server behind the plugin supports legal questions and jurisdiction-scoped research, drawing on Legora's legal research capabilities where they are available, and `ask_legora` is the only tool listed for it.